Before giving an agent a token countdown for its whole loop, check the model ID in the request. The one Haiku model that qualifies is claude-haiku-5-5, and the two Sonnet models are claude-sonnet-5-5 and claude-sonnet-5-6. Opus contributes claude-opus-4-7, claude-opus-4-8, claude-opus-5, claude-opus-5-5 and claude-opus-5-6. The remaining seven are claude-fable-5, claude-fable-5-1, claude-fable-5-2, claude-mythos-preview, claude-mythos-5, claude-mythos-5-1 and claude-mythos-5-2. These are the models that support task budgets, a Claude API beta enabled by the `task-budgets-2026-03-13` header.